About a minute is the time within which Claude Tag stops sending a Bundle credential once it has been deleted. The host access that the credential provided is removed along with it, and there is no way to reverse the step. The secret itself is not revoked at the service by this call. The operation is Delete Bundle Credential, a DELETE request to `/v1/organizations/claude_tag/bundles/{bundle_id}/credentials/{credential_id}` in the beta organization API.